**Cases and notices compared in the beta Compliance API**

Under `/v1/compliance/review/`, the Claude Platform's beta Compliance API exposes review cases, review notices and review items. Items are messages that Anthropic flagged for an organization to review. Cases and notices have parallel endpoints, which makes them easy to set side by side.

| | Review cases | Review notices |
|---|---|---|
| Read one | Get Review Case | Get Review Notice |
| Path | `GET /v1/compliance/review/cases/{case_id}` | `GET /v1/compliance/review/notices/{notice_id}` |
| ID in the path | `case_id` | `notice_id` |

Reading a single record works the same way for both. Get Review Case reads one review case identified by `case_id`, and Get Review Notice reads one review notice identified by `notice_id`.

The two resources are linked through the notice's `case_ids` field, and that link decides which notices appear in a list. List Review Notices, called with `GET /v1/compliance/review/notices`, returns the notices that Anthropic addressed to organizations the API key can reach, ordered newest first by default. It leaves out any notice for which the key lacks read access to even one listed case. Suppose a notice's `case_ids` holds three cases and the key can read two of them. That notice is not returned, because the rule requires the key to be able to read every case in `case_ids`. A key that can read all three cases would see the notice in its list.